**Macaly Cloud is only for simple sites like landing pages and blogs, right?**

No, its range is wider than that. The listing for Macaly Cloud, a plugin in the Claude marketplace, does name the simpler kinds of site: business websites, landing pages, portfolios and blogs. It also names custom applications, and its examples are CRMs, customer portals, dashboards, booking systems and internal tools. Because the plugin includes a persistent database and user accounts, such an application can keep records and let people sign in.